**Troubleshooting: the Google identity token for Claude API federation has no `email` claim**

*Context.* With Workload Identity Federation (WIF), a Google Cloud workload exchanges a Google-signed identity token for a short-lived Claude API access token. An Anthropic federation rule for Google Cloud should match two claims: `sub`, the service account's opaque numeric unique ID, and `email`, its human-readable address.

*Symptom.* You decode the token and `email` is absent, although your rule matches on it.

*Check the metadata request.* The metadata server includes `email` when the request carries `format=full`. Compare your call with this one, including the header:

```text
GET http://metadata.google.internal/computeMetadata/v1/instance/service-accounts/default/identity?audience=https://api.anthropic.com&format=full
Metadata-Flavor: Google
```

*Check the CLI command.* If the token came from gcloud, the command should pass `--include-email` together with the audience:

```bash
gcloud auth print-identity-token \
  --audiences="https://api.anthropic.com" \
  --include-email
```

*Check the audience while you are there.* The `audience` query parameter, or the `--audiences` flag, should carry the audience registered on the Anthropic side. In these examples it is `https://api.anthropic.com`.

*Confirm the fix.* Fetch a new token and decode it. The payload should show `iss` set to `https://accounts.google.com` and `aud` set to `https://api.anthropic.com`, followed by `sub`, `azp`, `email`, `email_verified`, and `exp`. Compare the `sub` and `email` values with the ones in your federation rule, since the rule should name the same Google service account through both claims.